Developers who want to work with skills programmatically have two options: using the pre-built skills that Anthropic provides, or uploading custom ones. Both are possible via the Claude API, which the anthropics/skills README lists alongside Claude Code and Claude.ai as a place to try skills. The guide that it recommends for this route is the Skills API Quickstart.